**Four hundred logged inputs and one busy app owner**

Handed four hundred cases pulled from logs, the owner of a Claude application is unlikely to get through them all, and an approval of unread inputs defeats the reason for asking. Sets well beyond a hundred cases have this problem. The remedy splits the review in two. Programmatic checks run over the cases nobody reads, while the owner reads a smaller selection spread across the kinds of input in the set. That selection is called a stratified sample.